**Q: Claude for Nonprofits, Enterprise versus Team. What does Enterprise add?**

The Claude for Nonprofits Enterprise plan is aimed at organizations operating at scale, and it contains everything in the Team plan. Beyond that, Enterprise provides more usage, although usage limits still apply, and an enhanced context window. It adds the Compliance API, which Anthropic offers for observability and monitoring. Two further additions are System for Cross-domain Identity Management (SCIM) and custom data retention controls. Features carried over from the Team plan include Claude and Claude Code, the pre-installed Claude for Nonprofits skills, nonprofit plugins, file creation, and central billing and administration.